Devon administers laptops for a university department. He edits the model list in the MDM (mobile device management) profile for Claude Desktop and pushes it, yet the app keeps showing the old models. The department also runs an HTTPS service that returns each user's settings.

That service is a bootstrap server, and when its response is available, the response is the effective configuration. Claude Desktop does not consult MDM for any key that the bootstrap server is permitted to set, so Devon has to change `inferenceModels` in the server's response.

The MDM profile's role is to supply the trust anchor: `bootstrapUrl`, the optional `bootstrapOidc` or `bootstrapHeaders`/`bootstrapHeadersHelper`, and the `bootstrapEnabled` opt-out.